**If I paste the link from my Claude plugin's share dialog into a team chat, who can open it?**

That depends on whether the plugin has a published copy. Normally, **Copy link** in the share dialog gives you a link to the plugin's page, and only people you've shared the plugin with can open it. The exception is when a published copy is available to everyone in your Team or Enterprise organization. In that case **Copy link** copies a link to the published copy instead, and anyone in your organization can open that one.